**Which claude.ai tools can slip past Validate tool calls, and do I ever see them later?**

With **Validate tool calls** on, the Inference hooks `tool_call` event (Claude Enterprise) might leave out calls to some of claude.ai's own tools, such as those that:

- list, search for or suggest connectors, plugins or skills
- suggest starting research or turning on web search
- search for other tools
- switch to a larger model
- end the chat
- give Claude the user's local time
- read the user's own past chats and saved memory

These calls and their results stay in the conversation, so your AI security server sees them in that conversation's next `prompt` event. If no further prompt follows, that later view never comes.